PATCH SPEC and PATCH REVIEW BRIEF are named paths in the Claude Security plugin's `ci-review` skill, the scan its GitHub Action runs. PATCH SPEC is the patch products contract, while PATCH REVIEW BRIEF sets out what a patch's researcher is asked. They appear in the skill like this:

```markdown
- [PATCH SPEC (the patch products contract)](${CLAUDE_PLUGIN_ROOT}/skills/claude-security/specs/patch-spec.md)
- [PATCH REVIEW BRIEF (what a patch's researcher is asked)](${CLAUDE_PLUGIN_ROOT}/skills/claude-security/specs/patch-review-brief.md)
```

The skill marks both as substituted at invocation, for verbatim use.